**Archiving: two effects and no undo**

Archiving changes a Claude Managed Agents memory store (beta) in two ways. The store becomes read-only, and new sessions can no longer attach it. A memory store is the resource that holds what an agent remembers between sessions. The step is one-way, because there is no unarchive operation to reverse it. With the Python SDK, the store's ID is the only argument shown:

```python
client.beta.memory_stores.archive(store.id)
```